**What's the safest default way to update an agent in Claude Managed Agents when a person is making the edit by hand?**

Include the agent's current `version` in the update. It must be >= 1, and sending it is the recommended default, particularly for interactive callers. Read the agent with `GET /v1/agents/{id}`, take `.version`, then call `POST /v1/agents/{id}`:

```json
{"version": 7, "system": "Answer in two short paragraphs."}
```

If the agent is no longer at version 7, the request fails with a 409 and you avoid overwriting a change you haven't seen. The check looks at the version number, so the 409 comes back even when the fields you sent already equal the stored values. Handle it by re-reading the agent and retrying with the version you get back.